A house-painting estimator app gets a one-line forecast from its weather provider. Its developer is about to wrap that line in a nested object under a made-up role called "function", assuming machine output needs special packaging. The Claude Messages API asks for less. A tool's output travels back to Claude in a message with the `user` role, as a content block with three fields: `type` set to `"tool_result"`, `tool_use_id` repeating the `id` of Claude's `tool_use` call, and `content` carrying the output. A plain string is fine for `content`:

```json
{
  "role": "user",
  "content": [
    {
      "type": "tool_result",
      "tool_use_id": "toolu_01T1x1fJ34qAmk2tNTrN7Up6",
      "content": "Morning fog, then sun. High of 64°F, wind 15 mph."
    }
  ]
}
```

This message goes last in the follow-up request's `messages`, after the original question and the `assistant` message that holds Claude's call.